**Handling a response that alternates calls and reasoning**

Response-handling code for Claude API server tools may meet a call, then a thinking block, then another call, all inside one response. The same placement of reasoning around calls is available for client tools too. This is interleaved thinking at work. A developer who sees Claude make a series of tool calls shouldn't take the series alone as a sign of it, since chains of calls happen with it and without it; what it changes is the location of the thinking blocks.